**Finding changes to the Claude Code cloud sessions setting**

If an organization turns Claude Code cloud sessions on or off, the Compliance API reports the change among the `updates` of a `claude_organization_settings_updated` activity at `GET /v1/compliance/activities`. The earlier state is in `previous_value` and the new state is in `current_value`, both booleans that can also be null. The type name uses "web" rather than "cloud": the entry to match is `claude_code_web_enabled`.